**The batch-aware tool loop in Python**

The batch-aware loop in the Claude Cookbook notebook "Encouraging parallel tool calls with a batch tool" (March 5, 2025) answers every `tool_use` block in a Claude turn. `process_tool_with_maybe_batch` runs a tool, unpacking calls to the wrapper `batch_tool`. `make_query_and_print_result` calls `client.messages.create` with `claude-sonnet-5-5` and prints the reply.

```python
tool_calls = [block for block in response.content if block.type == "tool_use"]
MESSAGES.append({"role": "assistant", "content": response.content})
MESSAGES.append(
    {
        "role": "user",
        "content": [
            {
                "type": "tool_result",
                "tool_use_id": tool_call.id,
                "content": process_tool_with_maybe_batch(tool_call.name, tool_call.input),
            }
            for tool_call in tool_calls
        ],
    }
)
response = make_query_and_print_result(MESSAGES)
```